The handover step for a Claude Enterprise MCP tunnel moves the values created in claude.ai from the Owner to the engineer who deploys the tunnel stack. The Owner gives the engineer the tunnel ID and the domain. The tokens, meaning the connect token and the setup token if one was created, are sent through the organization's secrets manager.